Interview notes or a recording of a client call can serve as the starting point for a patent application, with no reformatting by the attorney. Claude takes in such material whole and drafts with the attorney, using specialized tools that handle figures, chemical structures and sequence listings. This workflow runs inside the chat assistant of Solve Intelligence, a patent AI company profiled in an Anthropic case study.